A school cafeteria manager runs a plain, single-threaded Java utility that has Claude draft next week's lunch menu. The volunteer who maintains it wants output to appear progressively but is unsure what type the call hands back or how to loop over it.

With the Anthropic Java SDK's default synchronous client, `createStreaming` returns a `com.anthropic.core.http.StreamResponse<RawMessageStreamEvent>`. Declare that object as the resource of a try-with-resources statement, then call its `stream()` method and consume the chunks, for example with `forEach`:

```java
import com.anthropic.core.http.StreamResponse;
import com.anthropic.models.messages.RawMessageStreamEvent;

try (StreamResponse<RawMessageStreamEvent> streamResponse =
         client.messages().createStreaming(params)) {
    streamResponse.stream().forEach(chunk -> {
        IO.println(chunk);
    });
    IO.println("No more chunks!");
}
```

The SDK needs Java 8 or later. This example follows JDK 25 style, so on an earlier version `IO.println(...)` becomes `System.out.println(...)`.